**How to grow one generated test case into a test set**

This procedure follows the Claude Cookbook recipe "Generate synthetic test data for your prompt template" (August 2024), a Python notebook that uses the `anthropic` SDK. A test case here is one full set of values for a template's `{{variables}}`, written by Claude after a `<planning>` block in which it reasons about realistic values.

1. Generate a test case and keep it. The notebook stores each extracted set of values in a list:

```python
USER_EXAMPLES.append(extracted_variables)
```

2. Generate another one and compare the two. In the recipe's customer support example, run in a notebook that sets `MODEL_NAME = "claude-sonnet-5-5"`, the additional test case was still about Acme Corporation, but both the customer's question and the knowledge base were different.

3. Scale up. The recipe suggests running the generation code in a loop to produce more test cases.

4. Refine the plan. Editing the planning text further is the recipe's other suggestion for continuing from the first results.

5. Put the set to work. There are two uses. One is evaluation: substitute each test case into the template and see how Claude performs on it. The other is prompt improvement: pair the test cases with golden answers, meaning the ideal responses for those inputs, and place the pairs in the prompt as multishot examples, which are several sample inputs and outputs shown to Claude inside the prompt.